A developer at a software consultancy wants a reusable reviewer that always acts like a senior engineer, uses ready-made tools and can also trigger the team's own test runner. So far she has pasted the same role instructions into every conversation. With Claude Managed Agents, the role belongs on the agent, a persistent object created once and referenced by ID. In the Python SDK, the system prompt goes in the `system` parameter of `client.beta.agents.create`. A single `tools` list takes both the built-in `agent_toolset_20260401` entry and her custom tools, so one agent covers both.

```python
agent = client.beta.agents.create(
    name="Code Reviewer",
    model="claude-opus-5-6",
    system="You are a senior code reviewer.",
    tools=[
        {"type": "agent_toolset_20260401",
         "default_config": {"permission_policy": {"type": "auto"}},
         "configs": [{"name": "web_fetch", "enabled": False},
                     {"name": "web_search", "enabled": False}]},
        {"type": "custom", "name": "run_tests",
         "description": "Run the test suite",
         "input_schema": {"type": "object",
                          "properties": {"test_path": {"type": "string"}},
                          "required": ["test_path"]},
         "permission_policy": {"type": "auto"}},
    ],
)
```